**Our company has both a Claude Enterprise plan and a Claude Platform organization. Is the API procedure for bringing our own key the same for both?**

No. The three-call Admin API procedure for a customer-managed encryption key (CMEK) covers Claude Platform. Claude Enterprise has its own CMEK setup steps, and so do Claude Platform on AWS and Claude Models on Google Cloud (Anthropic managed).

For your Claude Platform organization, make the calls in this order:

1. Create the external key, which registers your key and returns an external key ID.
2. Validate the external key by that ID.
3. Attach the external key to a workspace.

Pick the workspace carefully before the third call, because attaching a key can't be undone.